**Path parameters of Delete Skill Version**

The Claude API's Delete Skill Version endpoint, listed in the beta API reference, has two path parameters, and both are strings. `skill_id` is the unique identifier for the skill. `version` identifies the version of that skill to delete. They appear in the URL in that order:

```
DELETE /v1/skills/{skill_id}/versions/{version}
```